A Client ID Metadata Document (CIMD), defined in draft-ietf-oauth-client-id-metadata-document, is a way for a connector's authorization server to learn which app is asking before it shows a consent screen. Under CIMD, Claude's `client_id` is an HTTPS URL. The authorization server fetches that URL while handling `/authorize` and reads Claude's registration details from it. As a result, the developer of the MCP server has no need to register Claude in advance, maintain a client database, or operate a Dynamic Client Registration (DCR) endpoint.